An unhandled-value crash takes down the upload filter at a wine importer: the developer had coded only for tagged and untagged files. Inference hooks file frames (beta, Claude Enterprise) report Microsoft Purview sensitivity labels with four answers in `sensitivity_labels.type`:

- `found`: `labels` lists the labels Anthropic found.
- `unreadable`: the file can hold a label, but Anthropic couldn't read one.
- `not_applicable`: Anthropic doesn't read labels from this kind of file.
- `not_checked`: Anthropic didn't read the labels, or the read didn't finish.

The outcome for each is the organization's policy, but the AI security server's rule must say what happens for `unreadable` and `not_checked`. Unknown values are treated as `not_checked`, as in this Python:

```python
KNOWN = {"found", "unreadable", "not_applicable", "not_checked"}
answer = frame["file"]["sensitivity_labels"]["type"]
if answer not in KNOWN:
    answer = "not_checked"
```